**`event_deltas` in the assistant-ui Managed Agents quickstart**

`event_deltas` is the option that the assistant-ui × Claude Managed Agents quickstart (a spreadsheet analyst in `managed-agents/assistant-ui` of anthropics/claude-quickstarts) sets when it opens a session's live event stream:

```
event_deltas: ["agent.message", "agent.thinking"]
```

While the model writes, the session emits `event_start`, then `event_delta` text fragments, then the buffered `agent.message`. The app's reducer, a pure function from the event log to chat messages, folds the fragments into the text part and reconciles when the buffered event lands. A preview is always a verbatim prefix of its final message.